Data that has aged past its retention period is not enough reason to cut off Anthropic's access to a retired bucket. What matters is whether the bucket's storage destination could be deleted. When deletion is possible, do it after you stop using the bucket; when it isn't, consult your Anthropic account team while the access is still in place. This order applies to customer-owned buckets used with Claude under the beta Enterprise Frontier Safeguards (EFS) offering.